Two questions about a Claude API response have two different answers. What does Claude do ahead of replying? That work is thinking, and `adaptive` is one of its types, never an effort level. How many tokens go into the response as a whole, counting the frequency and depth of that reasoning? The control for that overall spending is effort.